**What are all the possible product values in org analytics?**

*I'm writing one parser for several analytics endpoints and need a complete list. Do the names line up with cost reporting?*

They do. The `product` field in the Claude API's beta organization analytics rows uses the canonical Cost & Usage product names, of which there are five: `chat`, `claude_code`, `cowork`, `office_agent` and `chat_cowork_unified` (Chat and Cowork unified, Cowork's features inside claude.ai chat). When a row's product is `office_agent`, its per-surface breakdown is in that row's `office_metrics`.

Not every endpoint emits all five. `GET /v1/organizations/analytics/plugins`, for instance, yields only `cowork`, `claude_code` and `chat_cowork_unified`, and includes `product` only when the request grouped by it.